A bakery owner wants Claude to forecast her cash, and she asks where such a forecast is most likely to go wrong. Anthropic's Small Business plugin, in the GitHub repository anthropics/knowledge-work-plugins, includes a skill called cash-flow-snapshot. The skill's reference file, `gotchas.md`, lists five known edge cases and connector failure modes:

1. The QuickBooks accounts receivable (AR) aging report includes invoices already collected.
2. PayPal settlement lag varies by transaction type.
3. CSV column names are inconsistent across accounting exports.
4. Fixed costs are hidden in one-off accounts payable (AP) entries.
5. The confidence band formula breaks when the mean payment lag is zero.

Each entry pairs a "Bad" approach with a "Good" one. The plugin does not provide financial, tax, legal or HR advice, so she should review its outputs before use, with a qualified professional where appropriate.